`--min-idle <n>` is the pre-warming flag of the Claude Code self-hosted orchestrator, the optional process that starts runners as sessions queue. It keeps at least N idle session slots free by spawning standby runners proactively. The default, `0`, disables pre-warming. Pair it with the runner's own `--exit-if-unused-min` flag so that surplus standby runners reclaim themselves. Self-hosted environments are in public beta on Team and Enterprise plans.

```bash
# Orchestrator
claude self-hosted-runner orchestrator --hooks-dir ./hooks --min-idle 2

# Each runner
claude self-hosted-runner --exit-if-unused-min 10
```